Claude Mythos Preview (`claude-mythos-preview`) has limited coverage in the beta advisor feature, where an executor model performing a task consults an advisor model for guidance. On the Claude API it is listed for both the Messages API and Managed Agents. On Claude Platform on AWS it is listed for neither. Pairing rules restrict it further: a Claude Haiku 4.5 executor accepts Claude Mythos 5.2, 5.1 and 5 as advisors, but Claude Mythos Preview is not among its supported advisor models.